**Q: I'm mapping out an offboarding and role-change tool for Claude Enterprise. Which Admin API calls act on individual members?**

There are five member endpoints:

```
GET    /v1/organizations/users                       list, or look up by email
GET    /v1/organizations/users/{user_id}             read one member
POST   /v1/organizations/users/{user_id}             change role
DELETE /v1/organizations/users/{user_id}             remove
POST   /v1/organizations/users/{user_id}/sign_out    sign out everywhere (beta)
```

The `sign_out` endpoint is in beta and leaves the person in the organization, unlike `DELETE`. In the Python SDK, listing looks like this:

```python
client = anthropic.Anthropic()

users = client.organization.users.list(limit=20)

for user in users:
    print(f"{user.id}: {user.email} ({user.role})")
```

Reads need the `read:members` scope on your Enterprise Admin API key, and writes need `write:members`. Role updates can assign only `user` or `managed` (which also needs `write:rbac_groups`). Members holding `owner`, `membership_admin` or `primary_owner` cannot be modified or removed through the API.